"Approachable" is the worked example of a documented voice attribute in the brand-review skill of Anthropic's Marketing plugin. The skill defines it as friendly, clear, jargon-free and welcoming to beginners and experts alike. It also says what the attribute is not: dumbed-down, overly casual or lacking substance. Its sample of the attribute done right is "Here's how to get started — it takes about five minutes."